**I added up `list_cost` for all threads in my Managed Agents session and it doesn't match the session total. Is that a bug?**

It is expected. In the Claude API's beta Managed Agents sessions, a thread's `usage.list_cost` is its cumulative cost across all turns at public list rates. Per-thread figures do not sum exactly to the session's `usage.list_cost` for two reasons: each figure is rounded to the nearest cent independently, and the session figure additionally includes session runtime.

Treat the session's `usage.list_cost` as the authoritative number, since it is what a budget is enforced against. A thread's `list_cost` may also be missing, because it is absent until cost tracking is available for that thread.